Someone in Slack who has no Claude seat can still work with Claude in a channel, because channel work isn't charged to seats. With Claude Tag, what Claude does in channels and in group DMs is drawn from the organization's usage balance. To control how much of that balance is used each month, the organization sets a cap, and the name for that cap is the spend limit.